Adding explicit instructions or examples to a classification prompt is the suggested way to reduce foreseeable routing errors with Claude. A ticket might hint at a need without stating it, carry strong frustration, or bundle several problems together, and any of these might receive the wrong intent. A team's own tickets can reveal further patterns. Preparing the prompt for such situations is the strategy of accounting specifically for expected edge cases.